A biology instructor with several large sections cannot tell which students are falling behind until the midterm, and she would like to send extra practice to those who need it.

StudyFetch, a Claude-powered learning platform, has teacher features aimed at this. Anthropic's case study lists three things teachers can do: track student progress, assign targeted study materials, and receive AI-powered analytics on class performance. Progress tracking and analytics speak to her first problem, and targeted assignments to her second. On how teachers responded, StudyFetch CEO and co-founder Esan Durrani said, "Teachers have embraced StudyFetch beyond our expectations." He added, "They're asking for more ways to integrate AI-powered feedback and analytics into their teaching."